At a marketing agency, copywriters switch to a heavier model for one tough brief and then forget. Weeks later, all their small tasks are still running on it. The operations manager has resorted to a sticky note reading "switch back."

Claude Desktop on third-party (3P) can do the switching. Set `alwaysStartWithDefaultModel` to `true`, and every new chat, task, and Code session starts on the default model at its starting effort level, not on the user's last choice.

```json
{
  "inferenceModels": ["claude-sonnet-5", "claude-opus-5"],
  "alwaysStartWithDefaultModel": true
}
```

The first entry, Claude Sonnet 5, is the default model here. Copywriters can still choose Claude Opus 5 for a hard brief. When a user picks another model, or another effort level for the default model, that choice applies only to that conversation or session.